The General Translation connector requires the user to sign in with a General Translation account and approve the access that Claude receives. After that, Claude's reach is limited to the organizations and projects that the account itself can reach. Any of the connector's tools that publish content or change files ask for confirmation before they run. General Translation is an AI localization platform for software teams.